**The question Claude asks before a first file goes out**

A high school teacher asks Claude to send a worksheet to an app he has connected. He expected it to go at once, but Claude asks him first, and he wonders whether something is wrong.

Nothing is wrong. This is how Claude's connector file transfers work: Claude asks before it sends the first file to each app. Connector file transfers are the feature that lets a user ask Claude to send a file to a connected app or save a file the app offers.

The words "each app" matter. The check applies to the first file sent to every separate connected app, so if the teacher later asks Claude to send a quiz to a different app that has not yet received a file, Claude asks before that one as well.